**Q: I added my test-writer agent under `subagents` in Claude Managed Agents. Why isn't it listed for workflows too?**

The two lists are independent. In the `multiagent` block with type `multiagent_20261001`, `subagents.predefined_agents` names the saved agents that the session's agent can delegate to directly. `workflows.predefined_agents` names the saved agents that a dynamic workflow, a background program running many agents, can use. Each list starts out empty, and putting an agent in one does not copy it into the other.

If you want the test writer reachable both ways, add an entry for it to each list. This applies to the Managed Agents beta (header `managed-agents-2026-04-01`) on platforms that support this type. Amazon Bedrock accepts only the `coordinator` type.